A developer at a tutoring company has been asked to "connect our tools to Zoom" and cannot tell whether to write direct calls or let an AI assistant handle the work. A guide titled "APIs vs MCP Routing" exists for that choice. It belongs to the general skill of the partner-built Zoom plugin in Anthropic's knowledge-work-plugins GitHub repository, at `partner-built/zoom-plugin/skills/general/use-cases/apis-vs-mcp-routing.md`. The plugin is a Claude plugin for planning, building and debugging Zoom integrations.

The guide helps decide whether a request should go to Zoom APIs, to Zoom MCP, or to both. Zoom APIs suit deterministic system integrations, and Zoom MCP lets an AI agent choose tools according to context. To make the decision, the developer can work through the guide's decision matrix, example requests, three chaining patterns, MCP fit checklist, client and transport constraints, and routing guardrails.